**Understanding a long document without reading all of it**

Someone facing a lengthy PDF may want its content without going through every page. Uploading the file and asking for a summary meets that need. According to a reference answer used in the evaluation set of the Claude Cookbook "Retrieval augmented generation" guide, published in July 2024, Claude can summarize uploaded PDF documents in this way.